To gather a meeting's content for a Zoom Doc, the Zoom plugin's zoom-mcp skill, in Anthropic's knowledge-work-plugins repository, shows a search followed by an asset lookup. The search pairs a query, `q`, with year-month-day bounds named `from` and `to`; its example looks for "Q1 planning" between 2026-03-01 and 2026-03-06 using `search_meetings`. Fetching the assets needs a meeting ID or UUID, passed as `meetingId` to `get_meeting_assets`.

```text
search_meetings
  q: "Q1 planning"
  from: "2026-03-01"
  to: "2026-03-06"

get_meeting_assets
  meetingId: "MEETING_ID_OR_UUID"
```